If your code sends the `telemetry-destinations-2026-08-11` beta header to Claude Platform's telemetry destinations API, that header is no longer required. It belonged to the beta period of OpenTelemetry export, the feature that sends tracing spans to an OpenTelemetry destination you add. That beta ended on December 16, 2026, so a newly written integration can omit the header.